One script and two vault credentials are all the setup needed for a weekday morning Slack summary of your Slack channels and GitHub pull requests, running on Claude Managed Agents without a host process. Setup stays that small because every resource is defined as a file and applied with `ant apply`: the agent, the environment, a pair of memory stores, the vault, and the cron deployment, six in total. The project that posts this single short brief each weekday is the `daily-brief/` quickstart in Anthropic's claude-quickstarts repository.